# Comparison: what leaves a record in the Compliance API Activity Feed and what does not

The Activity Feed lists an organization's activity, newest first. Several events that look alike from the outside are treated differently, and the pairs below show where the line falls.

**Saving a setting versus a new default.** When someone saves a change, an activity such as `claude_organization_settings_updated` records it. When Anthropic changes a setting's default, nothing is written. Replaying the feed therefore cannot establish what a setting is today, and the Get effective organization settings endpoint supplies the current value.

**Editing the retention policy versus the policy running.** An admin's edit shows up as a `data_retention_periods` update in `claude_organization_settings_updated`. The deletions that the policy later performs on chats, projects, and published artifacts produce no `claude_chat_deleted`, `claude_project_deleted`, or `claude_published_artifact_deleted` entry. A chat with no `*_deleted` activity may well be gone.

**A session removed after its chat versus one removed with its scheduled task.** The type `ccr_session_deleted` marks the deletion of a session in the cloud. After the Compliance API or the retention policy deletes the session's chat, this activity can need hours or days to arrive. If the session was deleted because a user deleted a scheduled task, the activity is never recorded.

| Event | Recorded? |
| --- | --- |
| Admin saves a new retention policy | Yes |
| Anthropic changes a default | No |
| Policy deletes a project | No |
| Session deleted after its chat | Yes, possibly late |
| Session deleted with a scheduled task | No |

The late arrival has a consequence for collectors. Since `created_at` on `ccr_session_deleted` is the deletion time, the entry lands in a time window that may already have been read. Query older windows again and deduplicate on `id`.